**Code review: a team's Claude Code launch script**

A developer submitted this wrapper for review:

```bash
#!/bin/sh
# Our login shell is not the shell we work in.
# Commit bylines: set includeCoAuthoredBy in your settings.
# To use another agent for one session, edit the agent setting.
# Once inside, run /mcp disable [server-name] for unused servers.
claude --disable-slash-commands
```

**Last two lines.** These conflict. The `--disable-slash-commands` flag, which Claude Code 2.0.60 added on December 6, 2025, disabled all slash commands, and the comment asks teammates to type one. `/mcp enable [server-name]` and `/mcp disable [server-name]` were enabled in that same release for toggling MCP servers quickly. Remove the flag if the team needs them.

**Byline comment.** It recommends a deprecated setting. Version 2.0.62 (December 9, 2025) deprecated `includeCoAuthoredBy` when it added `attribution`, which customized both commit and PR bylines. Teammates may also notice a model name in "Co-Authored-By" commit messages, which was added in 2.0.60.

**Agent comment.** Editing a setting for a single session is unnecessary. Version 2.0.59 (December 4, 2025) introduced the `agent` setting, which gave the main thread a chosen agent's system prompt, tool restrictions and model. The `--agent` flag shipped alongside it to override that value for the current session, so the comment should point there.

**Shell comment.** The script states the mismatch and does nothing about it. The environment variable `CLAUDE_CODE_SHELL`, added in 2.0.65 (December 11, 2025), overrode automatic shell detection and was described as useful for exactly this case.

**Optional.** If the team wants its own command behind `@` file search, 2.0.65 also provided the `fileSuggestion` setting.